Vault credentials and host-executed custom tools are the two routes by which Claude Managed Agents gives an agent access to a non-MCP API or CLI that needs a secret. The vault route uses an `environment_variable` credential and is the first-class answer for cloud environments; self-hosted sandboxes do not support it yet. The custom tool route moves the authenticated call to your own process, which uses its own credentials, and is meant for cases where the vault credential doesn't fit.